**Who in my company can actually switch on Claude's Code Review? I'm a regular developer and can't find the setting.**

The setting belongs to admins. Code Review is turned on for the whole Claude organization by an Owner or a Claude Ship admin, who does it on claude.ai under Organization settings > Claude Ship (claude.ai/admin-settings/claude-ship#code-review). You need either the Owner role or the Claude Ship Admin permission in your Claude organization, both to enable Code Review and to change its settings later. Before anyone starts, confirm that the organization qualifies for Code Review. If you hold neither the role nor the permission, find someone in your Claude organization who does.